**A dependency scanner flags the agent project**

The nightly scan on Greta's repository turns red. It lists advisory GHSA-5474-4w2j-mq4c and several warnings about hono, a package that she never installed herself. Her project uses version 0.2.91 of the Claude Agent SDK for TypeScript, and she is about to force package overrides by hand.

Version 0.2.101 of the SDK was a security release aimed at these findings. It bumped `@anthropic-ai/sdk` to `^0.81.0` and `@modelcontextprotocol/sdk` to `^1.29.0` to resolve GHSA-5474-4w2j-mq4c and transitive hono advisories. Transitive means that hono arrived indirectly, as a dependency of a dependency.

Greta's fix is to upgrade the Agent SDK to 0.2.101 or later. If she moves as far as 0.3.143, she will find that both packages became `peerDependencies` in that version.